**I'm mapping Claude API routes to their data handling status. Which endpoints do the ZDR and HIPAA rules for self-hosted sandboxes cover?**

Three endpoints are covered:

- `/v1/agents`
- `/v1/sessions`
- `/v1/environments`

For these routes, self-hosted sandboxes in Claude Managed Agents (beta, header `managed-agents-2026-04-01`) are not eligible for zero data retention (ZDR), except for self-hosted Managed Agents under Legacy ZDR. They are also not eligible for HIPAA, a status that all Managed Agents sub-features share. A self-hosted sandbox runs the agent's tool calls on your infrastructure, but sessions remain stateful resources whose transcripts persist until you delete them.